# Review: a macOS rollout script for Claude Desktop on 3P

A colleague submitted this change for Macs running Claude Desktop on 3P (third-party inference). Inference requests from the agent, the Claude Code engine behind the Claude and Code tabs, failed certificate verification although the corporate CA was in the System keychain.

```bash
launchctl setenv NODE_EXTRA_CA_CERTS ~/certs/proxy-root.pem
```

**Wrong mechanism.** Claude Desktop is unaffected by a `NODE_EXTRA_CA_CERTS` value set through `launchctl setenv`. The variable belongs in the `env` block of Claude Code managed settings, which requires Claude Desktop 4.16336.0 or later.

**Wrong location.** Every user of the device must be able to read the file, and only administrators may change it.

**Incomplete contents.** Supply one PEM file holding the root of each private CA that sessions need; intermediates may accompany their roots. In Claude tab sessions the file replaces the CA list that the app gives the agent, so an omitted private CA can stop working there.

Suggested `/Library/Application Support/ClaudeCode/managed-settings.json`:

```json
{
  "env": {
    "NODE_EXTRA_CA_CERTS": "/Library/Application Support/ClaudeCode/corp-ca.pem"
  },
  "parentSettingsBehavior": "merge"
}
```

These are the devices' first managed settings, so `parentSettingsBehavior` is included; without it they can replace Claude Desktop's policy, including the sandbox. In existing settings, leave that key unchanged. After Claude Desktop is quit and reopened, the agent trusts these CAs in the Claude tab and in local Code sessions.

**Follow-up.** The author also plans to set `HTTPS_PROXY` in this `env` block, where it takes precedence over the app's value in Claude Desktop 1.44121.1 or later. To verify it, look in `main.log` for the line that names the proxy variables set or replaced and their settings file. The built-in GitHub connector has its own evidence: a `[github-mcp] bundled server connected` line with `HTTPS_PROXY` under `envKeys` means it was handed a proxy.